**Q: Once I've added the Caffeine connector, what can Claude do for me?**

Caffeine's marketplace listing names five activities. With the connector, Claude can create an app from a prompt, refine it by conversation, follow live build sessions, preview each draft, and manage every project in one place. The listing calls Claude "your hands-on build partner" in this role. Caffeine itself is an AI app builder that produces full-stack web apps and deploys them onto the Internet Computer (ICP). You need a caffeine.ai account, and any action that creates, changes, or deletes a project asks you first.